Someone on a newspaper's sports desk asks the newsroom engineer a quick question: has their channel been prepared for Claude yet? The engineer has only the identifier that Slack uses for the channel and would rather not page through every result to find out.

The Claude Tag List Slack Channels endpoint (`GET /v1/organizations/claude_tag/slack_channels`, beta) doubles as a lookup. It normally lists the set-up channels of one Slack workspace, but passing `slack_channel_id` as well narrows it to a single channel found by its Slack identifiers. The response's `data` field then gives a direct answer: it holds that channel if the channel is set up, and it is empty if it is not. In this mode `limit` and `page` are ignored, so any paging parameters left in the engineer's request have no effect on the result.